Disable API Key (`POST /v1/organizations/api_keys/{api_key_id}/disable`), a beta organization endpoint of the Claude API, has two effects on the key that it targets. The key's `status` field becomes `inactive`, and any request that uses the key is refused. Both effects last until the key is enabled again, so an application that authenticates with the key cannot make requests with it in the meantime.